**Q: How do I pick up a Claude Code conversation where I left off? Will that create a duplicate?**

Resume it with either of these commands:

```bash
claude --continue
claude --resume
```

Resuming doesn't create a duplicate. Claude Code reopens the session under the same session ID, and your new messages are appended to the existing conversation. A brand-new session would behave differently, since it starts with a fresh context window and none of the earlier conversation history.

If you do want a copy, so that the original conversation stays unchanged, fork the session with `--fork-session` or `/branch` instead.